**I honestly can't tell whether our previous self-hosted Claude Managed Agents release will run on the database now that the upgrade migrated it. Do I have to guess between redeploying and restoring the backup?**

Try the redeploy first. If the old release refuses the migrated database, it leaves that database unchanged, so restoring your backup is still available afterward. If the old release accepts the database, you keep every record, whereas a restore loses everything written since the backup started.

One caution applies when the old release is 0.16.x or earlier: after a redeploy, sessions that the new release served can fail or end, and they can lose their `/workspace` files.